Priya builds a search feature for a recipe app and has three ideas for ranking results. Before each attempt she copies the whole `src` folder to `src_backup_1`, `src_backup_2` and so on, in case an idea breaks something.

Claude Code checkpoints cover this without the copies. A checkpoint is a restore point for the files Claude edits, and each prompt that starts a turn creates one. They suit three jobs: exploring alternative implementations without losing the starting point, quickly undoing changes that introduced bugs or broke functionality, and iterating on variations while a working state stays within reach.

Priya asks Claude for the first approach and tests it. She then runs `/rewind`, selects that prompt, chooses **Restore code**, and tries the next idea. Files that only Bash commands changed aren't tracked, so she still needs Git for those.